Why might an extraction request with a sprawling, many-field schema respond more slowly than expected? Part of the wait can occur before the model, for example `claude-opus-5-6`, has started any work. The Claude API first processes the schema supplied in `output_config.format` for JSON outputs, and schema size matters because a large one can add latency. That preparatory step is the compilation of the JSON output schema.